**Tired of babysitting CI**

Sam opens the browser every few minutes to see whether a pull request's checks finished, then re-runs the flaky jobs by hand. He wonders whether Claude in the team's Slack channel could take that over.

Claude Tag can, acting as the Claude GitHub App. In a repository granted **Read and write**, Claude in a channel can do these things with GitHub Actions:

* Read workflow runs, jobs, logs, and artifacts, so it follows the pull request's CI and reports the result
* Re-run a run or its failed jobs
* Cancel a run in progress
* Dispatch a `workflow_dispatch` workflow
* Delete runs, logs, or artifacts
* Enable or disable a workflow

Sam names the repository and asks Claude to follow the CI run and re-run the failed jobs. If the repository is granted **Read-only**, Claude can still read workflow runs, but it can't change them.